# Choosing how to end or limit Claude sign-ins used by Desktop SSH sessions

When Claude Desktop is used with a Claude account, its SSH sessions run Claude Code signed in on a remote machine. The control to use at claude.ai depends on whose sign-in should end and whether the person stays in the organization.

| Goal | Action |
| - | - |
| A member wants to end their own sign-in | The member logs out under **Settings > Account**, where Desktop's sign-ins are named **Claude desktop app** |
| End every sign-in, remote machines included, but keep the person | In **Organization settings > Members**, open their row's menu and choose **Sign out everywhere** |
| Offboard the person | Remove them on the **Members** page |
| Offboard when an identity provider manages membership through SCIM | Remove them in the identity provider instead: delete them, deactivate them, or take them out of every group mapped to a role |
| Make future sign-ins shorter | Set **Shortened session length** under **Security** in **Organization settings > Organization and access** |

**Shortened session length** is the wrong tool for cutting off access now. It caps new sign-ins and may leave an existing one at its full length, so an existing sign-in ends by signing the member out. It also has no effect on the sign-in of Desktop's Code tab.

One goal has no matching control: no setting switches off just the Claude Code sign-in for remote machines. Not all plans and organizations get that sign-in, and admins can't list the members who have it, so plan as though each sign-in can last up to 30 days.